The `top_risk` field in the Meridian eval, a fictional example in Claude Academy's Introduction to Evals course, normally holds a sentence and is graded by an LLM judge, a second model that decides whether an answer is right. There is one exception. If a project report names no risk, the expected `top_risk` answer is `null`, JSON's empty value, and code can check it with an exact match.